Disabling the built-in URL-fetching tool, `web_fetch`, for a Claude Managed Agents agent takes one entry in the agent toolset's `configs`. The PHP and C# SDKs build that entry from the tool's own type, not from a config type shared by all tools. The type is `BetaManagedAgentsWebFetchToolConfigParams`. PHP developers write:

```php
BetaManagedAgentsWebFetchToolConfigParams::with(enabled: false)
```

The C# equivalent capitalizes the property name:

```csharp
new BetaManagedAgentsWebFetchToolConfigParams { Enabled = false }
```